**Checking an Approvals classifier before merging**

To learn whether a custom classifier for Claude Approvals answers correctly before it is merged, test it from a Claude Code terminal session. Confirm first that its `outputs` key uses `criteria` or `ordinal` types, since that is a condition of the test. You must also meet the usual conditions of `/eval-builder`, which is in public beta, including a Claude subscription and version 2.1.346 or later. The command is `/eval-builder classifier` plus the name, shown here for one called `change_risk`:

```text
/eval-builder classifier change_risk
```